Late on a Friday, a systems administrator is stuck on a setup error while putting Claude Code sessions behind the company's own proxy. A colleague suggests taking the proxy out of the path for an hour, or loosening the firewall broadly, just to see what starts working.

For the self-hosted Agent Proxy, that is the wrong way to debug. While fixing a setup error, keep the proxy and its rules in place, and open only the network paths that the Agent Proxy documentation lists. The error text points to a narrower fix. A heartbeat refused with status 400 calls for updating the proxy, for instance, and `Proxy refused to open a tunnel: 403` in a session calls for running `claude self-hosted-agent-proxy doctor` and reading its `API:` line.